Core Web Vitals and a performance score for a site's top organic landing pages come from PageSpeed Insights when a user of the Windsor.ai for Organic Traffic plugin for Claude runs `/page-speed-check`. A different question is how Google indexes a given list of URLs and what state the property's sitemaps are in. The plugin answers that one with Search Console URL inspection, under the command `/index-check`.